**Q: I bumped the Anthropic PHP SDK from 0.4.0 to 0.5.0 and now property names don't match and `omittable` seems to be gone. What happened?**

You ran into the two breaking changes of version 0.5.0 of the Anthropic PHP SDK (anthropic-sdk-php), released on 2026-01-30.

First, the special flag type `omittable` was replaced with just `null`. Code that relied on that flag type needs to use plain `null` instead.

Second, all class properties switched to camel casing, the style in which words are joined and each word after the first starts with a capital letter. Review every place where your code reads or sets a property on an SDK class and update the name to its camel-cased form.